**Terminal walkthrough: a first request to the Access Transparency transparency log**

This exercise confirms that a key can reach the transparency log (beta), the signed record of Access Transparency events served by the Compliance API. The Compliance API must be enabled for your organization, and the log exists only after the first Access Transparency event is recorded following enablement.

Reuse the Compliance Access Key you use for the Activity Feed. It needs the `read:compliance_activities` scope and travels in `x-api-key`, alongside `anthropic-version`:

```bash
curl --fail-with-body -sS \
  "https://api.anthropic.com/v1/compliance/transparency_log/checkpoint?organization_id=$ORG_UUID" \
  -H "x-api-key: $ANTHROPIC_COMPLIANCE_ACCESS_KEY" \
  -H "anthropic-version: 2026-10-21"
```

Whether `organization_id` is needed depends on the key. With a parent-organization key it is mandatory, names exactly one enrolled child organization, and produces `400` when left out. With an organization-level key it is optional, and any value sent must be that key's own organization. The UUID and the `org_...` tagged ID are both accepted.

Success returns the latest signed checkpoint. Changing the last path segment to `keys` fetches the verifier key set. `tile/{level}/{index}` fetches a Merkle hash tile and `tile/entries/{index}` fetches an entry bundle of leaf bytes. The checkpoint, tile and bundle responses follow the C2SP tlog-tiles wire format exactly.

If the key is the problem, the status tells you how. An invalid, deactivated or expired key yields `401`. A key missing the scope yields `403`. Sending no key at all, or one that is neither a Compliance Access Key nor a Console Admin API key, yields `404`. The error body is the standard Compliance API JSON envelope even though a successful checkpoint response is plain text.